**The one result that only Helm installs check**

Two log conditions are shared by Helm and Docker Compose installs of a Claude Enterprise MCP tunnel behind a forward proxy: the tunnel client's `relay authenticated` lines name your routes, and `at capacity` appears on no line. For Docker Compose, those two are the full expected output. An install deployed with Helm adds a third, a pod readiness value, which is `2/2` in the `READY` column for each of the tunnel's pods.